To spot declined answers, a home chemistry hobby app scans streamed text for phrases like "I can't help." Replies that just stop midway slip past that filter and get saved as complete.

The Messages API gives a direct signal. A stream that a safety classifier stops, called a streaming refusal, finishes with `stop_reason` `"refusal"`. It closes normally with no error event, and the stop reason comes only at the end. In the Python SDK:

```python
client = anthropic.Anthropic()
messages = [{"role": "user", "content": "Why does red cabbage juice change color?"}]

with client.messages.stream(
    model="claude-opus-5-6",
    max_tokens=1024,
    messages=messages,
) as stream:
    for text in stream.text_stream:
        print(text, end="", flush=True)
    response = stream.get_final_message()

if response.stop_reason == "refusal":
    messages.pop()
    print("\n[This response was stopped. Try rephrasing your message.]")
else:
    messages.append({"role": "assistant", "content": response.content})
```

Removing the declined turn matters, because later requests to the same model keep getting refusals while it stays in the history. The app should also discard the text it already displayed.